**Bitmovin connector: Player tools**

The Bitmovin connector for Claude lists six tools for Bitmovin's Player, and each name begins with `player_`:

```
player_describe_player_config
player_validate_player_config
player_render_stream
player_get_license
player_list_licenses
player_list_license_domains
```

Judging by their names, two concern player configuration, one renders a stream, and three concern licenses and license domains. The list comes from the connector's entry in the Claude marketplace.